**When archiving a rule may call for a Console session**

Holding an `org:admin` OAuth access token does not guarantee that a caller can manage every federation rule through the Claude API. For some rules a Console session may be needed. The token covers rules with either of two scopes, `workspace:developer` and `workspace:inference`, and the possible Console requirement applies to all other scopes. Before calling Archive Federation Rule (`POST /v1/organizations/federation_rules/{federation_rule_id}/archive`) with an OAuth token, check which group the rule falls in by looking at its `oauth_scope` value.